Remote sessions, the sessions that run in the cloud, leave no listing entry in Anthropic's Compliance API once they have been deleted. A request to the messages endpoint for a deleted remote session returns 404. This differs from chats that users delete in claude.ai, which remain listed with `deleted_at` populated. A remote session transcript that must outlast deletion has to be exported beforehand.